Regular prompting in Claude means explaining what is wanted, providing context and refining the output within a conversation. It works well for one-off tasks and for exploratory work, where something needs doing only once. Skills address the other case. A skill is a saved approach to a task that is active everywhere the user works with Claude, so the user doesn't have to re-upload materials or re-explain standards when the same kind of task returns.